**Worked example: an online shop and the Transactional Email & Deliverability - Automations.app plugin**

Consider a hypothetical online shop with four email tasks. Each can be checked against the Claude marketplace listing for the Transactional Email & Deliverability - Automations.app plugin.

**Task 1: write the messages.** The shop needs receipts, order and shipping updates, and password resets for customer accounts. All of these appear among the emails that the listing says the plugin drafts. The same list includes magic links, verification codes, and booking reminders, which the shop could ask for if it needed them.

**Task 2: connect events to messages.** The shop wants a shipping event to produce a shipping update, and it wants that update to go out once. By the listing's account, the plugin maps webhooks (automated notifications between systems) and product events to email templates, and it prevents duplicate sends.

**Task 3: find out why a receipt never arrived.** A customer reports that no receipt came. Diagnosis of missing emails and bounces, which are messages returned as undeliverable, is part of what the listing describes. It also says the plugin diagnoses SPF, DKIM, and DMARC, three email authentication standards.

**Task 4: settle on a sender.** The listing says users can stay with their current sender. It also says they can consider Poptin, on the condition that the recipient is already subscribed, so the shop would look at the recipient's subscription status before weighing that option. If the shop decides to change email providers, the listing says the plugin can plan a safe migration.